**A teammate set our Claude agent's permission policy to `auto` in Terraform and says that means tool calls never wait on us. True?**

No. Under the `auto` permission policy, a tool call can pause until your client approves or denies it, so the application has to be ready to respond. This is how a Managed Agents agent with that policy looks in the beta `anthropics/anthropic` provider:

```hcl
resource "anthropic_beta_agent" "assistant" {
  name  = "Coding Assistant"
  model = { id = "claude-opus-5-6" }
  tools = [{
    agent_toolset_20260401 = {
      default_config = { permission_policy = { auto = {} } }
      configs = [
        { web_fetch = { enabled = false } },
        { web_search = { enabled = false } },
      ]
    }
  }]
}
```

The `model` argument is an object holding the `id`. The toolset's `default_config` carries the permission policy, and the two `configs` entries, keyed by tool name, disable `web_fetch` and `web_search`.